**Forty customers, thirty-one profile rows**

An app with forty Linked billing customers, thirty-one of them active last week, gets thirty-one profile rows in a per-customer report for that week, one each, since only a user profile with usage in the time range is listed. To produce that shape, call either the usage endpoint or the cost endpoint of the Usage and Cost Analytics API, leave `time_bucket_width` out of the request, and group by nothing except `user_profile_id`. Claude Platform OAuth, which provides Linked billing, is a Beta Service whose behavior can change.